For months, a ski-resort concierge bot has relayed Claude's raw response bytes straight to guests' browsers, where a standard event listener prints each fragment. The resort now plans to route traffic through Amazon Bedrock's `bedrock-runtime` endpoint, and the developer asks whether that pass-through will survive the move.

Incremental output will still be there. The `bedrock-runtime` endpoint supports Messages API streaming, and it does so for all Claude models. The catch is the wire format: this endpoint does not stream plain server-sent events (SSE), the format behind the `event:` and `data:` lines that a request with `"stream": true` normally produces.

A relay built on the assumption of plain SSE cannot be carried over unexamined. The developer should review that piece before switching to `bedrock-runtime`, and does not need to change Claude models to keep streaming.